The On-Call Kit's template message to a Claude organization Owner describes the kit as propose-only, with everything read-only, and says that nothing will act autonomously. Paging stays off until after a two-week shadow period, which the team and the Owner review together. In that shadow period Claude only posts drafts to a review channel, and humans run on-call as usual. The message is part of the kit's TAG-SETUP.md guide to Claude Tag.